`anthropic-fast-output-tokens-remaining` tells a Claude API client how many fast mode output tokens it has left. It arrives as a response header alongside `anthropic-fast-output-tokens-limit`, the maximum fast mode output tokens per minute, and `anthropic-fast-output-tokens-reset`, the time when that output limit resets. Fast mode is the premium option for higher output tokens per second, set with `speed: "fast"` in the Messages API. The limits can also be looked up in the Claude Console, on the Rate limits page at platform.claude.com/spending/rate-limits.